An incident-triage bot pulls server logs through a tool. Its developer sized Claude's token allowance by adding up only what Claude writes, and the bot now wraps up investigations sooner than she expected.

Her estimate left out the logs. With task budgets, a Claude API beta feature set through `task_budget` in `output_config` with the header `task-budgets-2026-03-13`, tool results count as spend. When her client appends a new `tool_result` block to the resent history, Claude has not seen those tokens before. They are deducted along with whatever Claude generates in that request.

For example, a 2,800-token tool result followed by 4,000 tokens of thinking and another tool call takes 6,800 tokens from the countdown. On a supported model such as `claude-opus-5-6`, she should include the expected log volume when choosing `total`, which covers thinking, tool calls, tool results and output.